**Q: My custom subagent keeps picking up instructions from my CLAUDE.md files, which have nothing to do with its job. Can I run it without them?**

Yes, with `omitClaudeMd`. Claude Code 2.1.271 (September 14, 2026) added it in two places: the frontmatter of an agent definition, and the JSON passed to the `--agents` flag. It let custom subagents and plugin subagents run without the user, project and local CLAUDE.md files, which are the instruction files Claude Code otherwise loads at those three levels.

There was one exception: managed policy files still loaded. A subagent using `omitClaudeMd` therefore skipped your own and the project's CLAUDE.md content, but the option was not a way to drop managed policy.